A drafted board consent must not be circulated for signature unreviewed. To say so on the document itself, a note is placed above the draft identifying it as a draft for attorney review and not an executed consent. The note adds that a licensed attorney reviews it, edits as needed and takes professional responsibility before it goes out. It is kept separate from the consent and removed before signing. This is the pre-execution note required by `/written-consent`, a skill in Anthropic's claude-for-legal corporate-legal plugin.